The `trade-study-report` skill in Anthropic's Claude for Manufacturing plugin reads cost from the plant's ERP system (Oracle NetSuite or Infor M3) when one is connected. When ERP cost is not available, the skill tells Claude to price the design options from a supplied estimate or from a document, and to give the source of that figure, rather than leave cost unscored in the comparison.